Getting full class definitions in a Zoom Video SDK for Linux project requires extra includes. The Zoom plugin's video-sdk/linux skill maps them out: `IZoomVideoSDKUser` is in `helpers/zoom_video_sdk_user_helper_interface.h`, virtual audio classes in `helpers/zoom_video_sdk_audio_send_rawdata_interface.h`, video source/sender in `helpers/zoom_video_sdk_video_source_helper_interface.h`, and `IZoomVideoSDKChatMessage` in `zoom_video_sdk_chat_message_interface.h`. This mapping should always be rechecked, since what is forward-declared may differ by SDK version. The includes are needed because one header contains forward declarations only: `zoom_video_sdk_def.h`.

```cpp
// zoom_video_sdk_def.h only forward-declares classes!
#include "zoom_video_sdk/helpers/zoom_video_sdk_user_helper_interface.h"
#include "zoom_video_sdk/helpers/zoom_video_sdk_audio_send_rawdata_interface.h"
#include "zoom_video_sdk/helpers/zoom_video_sdk_video_source_helper_interface.h"
#include "zoom_video_sdk/zoom_video_sdk_chat_message_interface.h"
```